A weather-data startup uses Claude Platform on AWS, and its developer borrows a snippet from a friend whose company pulls Claude activity records with an API key. Adapted to the startup's setup, the snippet returns 404 `Not found`, and checking the key's prefix leads nowhere.

The advice about `x-api-key` and the `sk-ant-api01-` or `sk-ant-admin01-` prefixes applies to key-based Compliance API calls. On Claude Platform on AWS, and likewise on Claude Models on Google Cloud (Anthropic managed), Compliance API requests use the platform's credentials instead of a key. Sending those credentials is the fix for a bare 404 `Not found` there.

The response is easy to misread because its status, `not_found_error` type and message are the same as for a path that does not exist, whichever endpoint or resource ID is involved.